**Q: So I lead a small backend team, and people keep asking me whether to open Claude.ai or fire up Claude Code for API work. How would you split it?**

Anthropic draws the line in its October 2025 article "How to integrate APIs seamlessly." Claude.ai, the web interface, is recommended for evaluating new APIs, understanding authentication requirements, planning error handling before implementation, and researching vendor-specific API behavior through web search. It also supports sharing integration approaches with a team. Claude Code, the agentic terminal tool, is recommended for generating boilerplate client code, implementing complex authentication flows across multiple files, and creating comprehensive test suites. Anthropic calls Claude Code's terminal integration essential for implementations that touch configuration files, environment variables and CI/CD pipelines.